The vendor-agreement-review skill in Anthropic's commercial-legal plugin is typically used for purchasing-side contracts, where vendors supply the company. Even so, the skill keeps its side check, the step that determines whether the company is buying or selling, in force. The reason it gives is that a "vendor agreement" could be the company's own template sent to a vendor as part of a reseller arrangement, and that situation is sales-side.